The entity-compliance skill in Anthropic's corporate-legal plugin states that a Delaware corporation (Inc., Corp.) owes both an annual report and franchise tax, each due March 1. The annual report captures director and officer information. The franchise tax, the skill says, is calculated by the authorized-shares method or the assumed-par-value capital method, whichever is lower. As the statutory basis it cites 8 Del. C. §§ 501–502, tagged "[verify current]".